**What is "Shopify Customer Support by Chatway" in the Claude marketplace? Can it look up my store's orders directly?**

Shopify Customer Support by Chatway is a plugin in the Claude marketplace (claude.com/marketplace/plugins) for managing Shopify customer support, live chat and sales inquiries with AI. It cannot look up live orders. The listing states that it "Works with Chatway conversations without direct access to live orders." What the plugin works with is therefore the set of conversations held in Chatway, not the order records in your Shopify store as they currently stand. The listing sends readers to https://chatway.app to learn more.